A contractor wiring Claude into a bicycle-shop inventory tool is asked by the setup script for an identifier beginning with `wrkspc_` and for a region. He has neither and does not know where they come from.

The identifier is a workspace ID for Claude Platform on AWS. Workspaces are created from the AWS Console once account setup is complete, and the console prompts for one at that point. Each workspace is bound to a single AWS region, so the region that his script needs is the one his workspace belongs to. He can look up the ID in two places: under **Workspaces** in the Claude Console, or in the **Workspaces** section of the **Claude Platform on AWS** service page in the AWS Console. It has the form `wrkspc_` followed by an alphanumeric identifier.